Two body shops in the claims ledger share most of their name, and a prompt engineer finds that her agent lumped their flagged claims together. She wants the exact rule from desk_agent, the auto claims eval in the anthropics/claude-cookbooks repository.

It is the repair shop indicator in step 9.9, the fraud score of the fictional Acme Insurance manual. The indicator counts ledger rows for any policyholder, not only the current one, at the shop named on this estimate. A row counts when its SIU flag is Y (SIU is where the manual refers fraud cases) and its loss date falls in the 12 months ending on this date of loss. The full shop name must match, because shops with similar names are different businesses. Her agent should have counted only rows carrying the estimate's shop name in full.